An agency director has two minutes before a client call and needs to know whether a junior writer's landing page is broadly on target. He does not have time to read a line-by-line critique. A review from the brand-review skill, part of the marketing plugin in Anthropic's knowledge-work-plugins repository, opens with a Summary section suited to that. It has three elements. The first is an overall assessment of how well the content aligns with brand standards, or of its general quality, since the skill does a generic review when no brand guidelines are available. The second is a 1-2 sentence summary of the biggest strengths. The third is a 1-2 sentence summary of the most important improvements. Individual issues come afterward, in the Detailed Findings table.